"Take the limit off for an hour, then put it back" is the plan of a developer whose agent is reworking the ordering system of a bakery chain. The second half of that plan cannot happen. In Claude Managed Agents (beta header `managed-agents-2026-04-01`), posting `{ "budget": null }` to `https://api.anthropic.com/v1/sessions/$SESSION_ID` removes the session's spend cap in one direction only, and a removed budget can never be re-added.

What the developer actually wants is more room while a limit stays in force. That is an update to `max_list_cost` on the same endpoint, with a higher value that exceeds the list cost already consumed. The amount is in cents, so this raw HTTP body allows $75.00:

```json
{ "budget": { "type": "limit", "max_list_cost": { "amount": "7500", "currency": "USD" } } }
```